**Reading the two cache fields in a Claude usage response**

`cache_read_input_tokens` and `cache_creation_input_tokens` are the Claude API response fields for tracking how effective a prompt caching strategy is. The former counts tokens retrieved from cache, and the latter counts new tokens written to it. For a 50-token user question asked against a 200k-token document that is already cached, the usage looks like this:

- `cache_read_input_tokens`: 200,000
- `cache_creation_input_tokens`: 0
- `input_tokens`: 50

Together these three values make 200,050 input tokens.